**`drawing_revision_priced_to` and revision mismatches**

`drawing_revision_priced_to` is the header field of the claude-for-manufacturing plugin's geometry estimate that holds the drawing revision every feature was read from. `quote-build` blocks when this value differs from the `revision` on the intake form line, because the estimate was built to another revision. The work then returns to step 7 of `rfq-to-quote`, the design step that emits the estimate.

```yaml
drawing_revision_priced_to: "2"
```